**I'm building a "lock down" step that withdraws all tools near the end of a Claude conversation. Is there any tool I have to leave alone if we used async tools?**

Leave the wait tool alone. In the Claude Messages API, a request whose messages include a running result or a late result of an async call needs the wait tool to be available after the last message. If it isn't, the request returns a 400 error. This matters once you use mid-conversation tool changes (beta), because `tool_addition` and `tool_removal` blocks alter which tools are available as the conversation proceeds. Your lock-down step can withdraw custom tools with `tool_removal`, and their outstanding calls still accept late results, but the wait tool has to remain available at the end of the request.